**Briefing: tripwire tests in the Anthropic SDK for Python**

*Background.* The Anthropic SDK for Python is mostly generated from an OpenAPI spec, with hand-written code on top. Some of that hand-written code lists things taken from generated types, and the two can drift apart. The CLAUDE.md guide of the anthropic-sdk-python repository answers this with tripwire tests.

*Definition.* A tripwire test asserts no behaviour. It takes a hand-written list and the generated type the list was derived from, compares them, and goes red when the spec changes one without the other.

*When one is mandatory.* Anything hand-listed from generated code needs a tripwire. The guide names three cases: the fields an accumulator folds, the union members a tuple tracks, and the literals a map covers. The risk it gives is that, without the test, a new field or variant is dropped silently.

*What a failure must say.* The assertion message or a comment names the hand-written code that has to change. `test_tracks_tool_input_type_alias_is_up_to_date` is the guide's example of doing this.

*Tests that exist.* The guide lists these:

- `test_message_delta_fields_are_all_accumulated`, in a stable and a beta version
- `test_tracks_tool_input_type_alias_is_up_to_date`, in a stable and a beta version
- `test_binary_media_types_track_generated_api_types`

*Status.* The guide describes tripwires as a stopgap. Its goal is for the generator to emit anything that depends on generated output, so that a spec change updates that code directly. Each tripwire goes away once the generator produces the code it guards, and contributors keep writing them until that happens.